Some questions call for results from only certain websites, and others call for pages published within a certain period. Claude can tighten a web search along either line, by naming specific domains or by setting a publication-date window. Both narrowing options are described in the Claude marketplace listing for the AWS Web Search plugin, which serves results from an Amazon-operated web index.